**I pulled the same week of costs twice from the Claude Enterprise Analytics API, a few days apart, and the totals differ. Shouldn't past numbers be immutable?**

They aren't. Values from the cost and usage endpoints can change after they first appear, and no fixed date exists after which a month's values become final. Each cost and usage response includes a `data_refreshed_at` timestamp that helps you judge what you received. Anything dated after that timestamp is incomplete. Data from before it carries no guarantee either, because it might be incomplete too. Storing `data_refreshed_at` next to each pull tells you which refresh a number came from, and requesting past periods again picks up later changes.